A knitting-pattern shop has a converter that rewrites vintage patterns in modern notation, built on Claude Haiku 4.5. The owner asks the developer for two upgrades: load a 300K-token archive in one request, and add a dial for how hard the model works.

The converter can keep running, since Claude Haiku 4.5 is the previous-generation Haiku and is still served. Neither upgrade fits it, though. Its context window is 200K tokens and its output stops at 64K tokens, so the archive has to be split. It has no `effort` parameter. Thinking on Claude Haiku 4.5 is manual extended thinking, where the request sets a token allowance with `budget_tokens`.

Claude Haiku 5.5, the successor, has a 1M context window and `effort` from `low` through `max`. Moving there means removing `budget_tokens`, which returns a 400 on Claude Haiku 5.5.